**I'm new to Zoom's Video SDK for Web. My understanding is that the SDK secret stays on my server and the backend creates the token. Is that right, and what else do I need before joining a session?**

That's right. The Zoom plugin for Claude, in Anthropic's knowledge-work-plugins repository, has a Video SDK Web preflight runbook whose credentials step lists three requirements. The Video SDK app credentials, the SDK Key and Secret, are stored server-side. The session token is a JWT (JSON Web Token) that the backend generates. Finally, the session fields must be resolved before the join: `sessionName`, `userName` and the role type.